**`async_tools` and `permission_policy` in Managed Agents (Java SDK)**

`async_tools` and `permission_policy` are two Managed Agents fields that version 3.19.0 of the Anthropic Java SDK added on 2026-12-09. They sit on different objects. `async_tools` was added to both sessions and deployments, while `permission_policy` was added to custom tools. The release introduced them under the heading of async tools and Managed Agents custom tool policies.